**Can PHP reach Claude through AWS, Google Cloud or Microsoft?**

*We buy everything through our cloud provider. Does the PHP library only work against Anthropic's own API?*

It works with three cloud platforms as well. The official Anthropic PHP SDK ships a separate client class for each:

- Amazon Bedrock uses `Anthropic\Bedrock\MantleClient`.
- Google Vertex AI uses `Anthropic\Vertex\Client`.
- Microsoft Foundry uses `Anthropic\Foundry\Client`.

Pick the class matching the platform where you run Claude, and use it in place of the standard `Anthropic\Client`. Construction differs between them. `MantleClient` is built with `new`, while the Vertex and Foundry clients have private constructors and come from a static `fromEnvironment()` method.